**Worked Example: Scoping and Repairing an Internal Zoom App Rollout**

Suppose a developer has built a Zoom app for their own company and wants colleagues to use it. This hypothetical case follows the enterprise app deployment guide in the Zoom plugin, a partner-built Claude plugin in Anthropic's knowledge-work-plugins GitHub repository.

The guide begins with clarification. Is this an internal app for a single account, or a public Marketplace app? In this example it is internal. Next comes the customer's intent, where the guide offers three options: admin pre-approval plus user install, account-level installation, or restriction of installs to specific users or groups. The developer answers that an admin should pre-approve the app and each colleague should then install it.

Those two answers give meaning to the first of the guide's common fixes, which is to ensure the app is configured for the right audience and install flow. The developer compares the app's configuration with the stated goal of a single-account audience and user installs after pre-approval.

Later the developer adds a scope, meaning a permission the app requests. The guide's second fix pattern now applies in full: the required scopes need to be approved, and because the scopes changed, users need to have re-consented.

Finally, one colleague reports being blocked from the app. For blocked users the guide's direction is to check the account admin's Marketplace policies, so the developer takes the report to the admin and asks for those policies to be reviewed.